A `[PENDING]` marker, which is different from `[PLACEHOLDER]`, on a field in `~/.claude/plugins/config/claude-for-legal/commercial-legal/CLAUDE.md` shows a question left unanswered when setup was paused. Such a partial configuration begins with a comment recording the stopping point:

```
<!-- SETUP PAUSED AT: [section name] — run /commercial-legal:cold-start-interview to resume -->
```

Progress is saved this way when the user says "stop", "pause" or "let me come back to this". Claude is instructed to do so by the cold-start-interview skill of the commercial-legal plugin in the GitHub repository anthropics/claude-for-legal.